**Q: Is PR Steward just Code Review under a new name? I keep seeing "Claude Ship" too.**

They're separate agents. Claude Ship is the group, and PR Steward is one of its agents, alongside Code Review and Claude Approvals. PR Steward is the one that pushes commits to open GitHub pull requests for review feedback, failing checks, and merge conflicts. It also builds on the other two: it works on findings that Code Review marks **Important**, and it works on the Claude Approvals check where a commit can fix what the check waits for. PR Steward is in public beta on Claude Team and Enterprise plans.